**A skill is an advisory control**

A skill in Claude Code, a `SKILL.md` folder of instructions, counts as a control, but an advisory one. It makes Claude likely to apply a policy while code is written, and nothing forces a session to comply. For a policy that must always hold, put something deterministic behind the skill. That can be a hook that blocks the action, or a review pass that re-checks the policy at the pull request.